**Config review: a retention change for risk detection**

A teammate proposes this edit to the settings file of a self-hosted Claude Managed Agents server on Docker Compose. It concerns risk detection, which reviews agent sessions and stores its reviews and past checks in your database.

```yaml
risk_detection:
  serve: true
  retention_age: 168h
```

**Comment 1: placement is right.** Docker Compose needs these settings in the file rather than in variables, and each dot in `risk_detection.retention_age` is correctly written as a nesting level. Should a `risk_detection` section already exist, merge the keys into it. A Kubernetes deployment would put them under `config` in the existing `server` block.

**Comment 2: this blocks startup.** With `serve: true` set by hand, a `retention_age` under `672h` keeps the server from starting. The same happens if the server is set up for several tenants, or if a `mail` section has only one of `mail.username` and the password.

**Comment 3: dropping `serve` won't give you `168h`.** When `serve` is unset and the server offers risk detection, it substitutes `672h` for the shorter value, and data is still deleted.

**Comment 4: deletion is permanent.** Today, with no `retention_age`, reviews never expire, and they outlive deleted sessions. Once a value is applied, deletion starts about a minute later, cannot be reversed, and keeps going even if risk detection is turned off.

Suggested replacement, if the team accepts permanent deletion:

```yaml
risk_detection:
  serve: true
  retention_age: 672h
```

Apply the change after merging.